The developer of a recipe app sends the same block of instructions, about 1,200 tokens long, at the start of every request. He would like to avoid having that repeated text treated as brand new each time, but he is unsure whether it is long enough to qualify.

The feature he wants is prompt caching, which stores a prompt for reuse, and it applies only above a minimum length. With Claude Opus 4.8, Anthropic lowered the minimum cacheable prompt length to 1,024 tokens.

His 1,200-token block clears that threshold on `claude-opus-4-8`, so it is long enough to cache. A shorter block, say 800 tokens, would still fall below the minimum. His first step is to count the tokens in the repeated text and compare the total with 1,024.